A person with no programming background can still teach Claude a repeatable workflow, such as a company format for meeting notes, by writing out the instructions in Markdown. Code is unnecessary for simple cases, while authors who need more advanced functionality have the option of attaching executable scripts. What either author ends up with is a custom skill, a folder of instructions and resources that Claude loads when relevant.